A front-end developer is using Claude in Chrome from Claude Code to click through several websites. Most load without interruption, but on one of them work stops and a request appears before Claude has even accessed the page. She wonders whether she misconfigured something.

This is expected behavior. There are some websites on which Claude requires approval for every action. When you navigate to one, a **New permissions required** prompt appears, and Claude asks for permission before accessing the page or taking any action there. The prompt shows up in the extension side panel, Claude Cowork, or Claude Code, so she sees it in Claude Code itself. She continues by choosing "Allow this action," "Always allow actions on this site," or "Decline." Claude in Chrome is available on Pro, Max, Ultra, Team and Enterprise plans.